Entering a `ghe.com` hostname in the GitHub Enterprise Server admin setup is how repositories on GitHub Enterprise Cloud with data residency get Claude's automated pull request reviews. The person who does this is an Owner. Although a `.ghe.com` deployment isn't a self-hosted server, it borrows the GitHub Enterprise Server admin steps to connect to Code Review for Claude Code, which requires a Team or Enterprise plan.